**My understanding is that a company can find product-market fit and still fall apart after launch. Does Anthropic's Founder's Playbook agree, and what does it say goes wrong?**

It agrees. Anthropic's Founder's Playbook calls finding product-market fit "the hardest problem in the early startup lifecycle" and says the founder's challenge at the Launch stage becomes keeping it. Companies with real traction may still come apart if the organization supporting the product can't keep pace. The playbook tells founders to watch for four failure modes: technical debt comes due, the founder becomes the bottleneck, security and compliance can no longer be deferred, and the company expands before it is ready.